**Before I run redact on a memory version: what exactly goes away, and will I still know who made the change and when?**

You will. RedactMemoryVersion in Claude Managed Agents keeps the actor and the timestamps of the version (the `memver_...` snapshot recorded for one mutation of a memory). It clears four fields: `content`, `content_sha256`, `content_size_bytes` and `path`. Note the last one: the memory's path is removed from that snapshot along with its text, hash and size.

```http
POST /v1/memory_stores/{memory_store_id}/memory_versions/{version_id}/redact
anthropic-version: 2026-10-21
anthropic-beta: agent-memory-2026-07-22
x-api-key: <key>
```

The request names one version by ID. Redaction also works on an archived memory store. As with other memory store calls, which are in beta, sending both this header and `managed-agents-2026-04-01` returns a 400.